**Q: I'm writing a parser. What top-level keys should I expect when the Claude Tag workspace update succeeds?**

The example 200 response of the Claude API's beta Update Slack Workspace endpoint, `POST /v1/organizations/claude_tag/slack_workspaces/{id}`, has seven top-level fields: `id`, `created_at`, `settings`, `slack`, `sources`, `type` and `updated_at`. The `slack` field is an object containing `workspace_id`, and `type` has the value `"slack_workspace"`. Here is that example with the contents of `settings` and `sources` removed for brevity:

```json
{
  "id": "id",
  "created_at": "2019-12-27T18:11:19.117Z",
  "settings": {},
  "slack": {
    "workspace_id": "workspace_id"
  },
  "sources": {},
  "type": "slack_workspace",
  "updated_at": "2019-12-27T18:11:19.117Z"
}
```

The body as a whole is a `BetaClaudeTagSlackWorkspace` object. Note that `workspace_id` sits inside `slack`, not at the top level.